Finding the right instructions depends on who will use the feature. An organization that needs to know which models Enterprise Frontier Safeguards (EFS, in beta) supports on Google Cloud's Agent Platform, or how to enroll, looks in Google's EFS documentation. A company whose goal is to provide EFS to customers of its own uses another set of instructions instead, called the Google Cloud setup steps for platforms.